# How to choose a rule set by user group with Inference hooks

With Inference hooks (Claude Enterprise organizations only), Anthropic posts each governed request to your AI security server and waits for an allow or deny verdict. The JSON body, called a frame, has an `actor` object for the user, and `actor.groups` lets the server apply different rules to different groups. It covers groups created in claude.ai and groups provisioned by your identity provider.

**Step 1: Separate the three states.** A list of objects gives one group's `name` per object. An empty list says the user belongs to no group. Null, or a missing field, says the groups aren't known.

**Step 2: Write a default policy for the unknown state.** You will see it on every request where `actor.id` is null, which includes a connection test and many requests from Claude Tag. You will also see it when Anthropic can't look up the groups.

**Step 3: Branch explicitly.** This Python function returns the name of one of your own rule sets:

```python
def pick_rules(frame):
    groups = frame["actor"].get("groups")
    if groups is None:          # null or absent: not known
        return "unknown_groups"
    if not groups:              # known: in no groups
        return "no_groups"
    names = {g["name"] for g in groups}
    if "Finance" in names:
        return "finance"
    return "standard"
```

The `is None` test must come first. A single `if not groups` check would merge "unknown" with "none".

**Step 4: Account for how names behave.** Two groups can share a name, so the `"Finance"` branch fires for members of every group called Finance. A name can also change. If the group is renamed, the branch stops applying to it and its members fall through to `"standard"` until the rule is updated.